A construction firm's developer wants an agent that works from building specifications over long sessions. Her to-do list has three items she dreads writing: getting the spec files to Claude, cutting the time and cost of material that every request repeats, and coping with conversations that keep growing.

Claude Managed Agents, which is in beta, lines up with that list. It reads files that she uploads, and it has prompt caching and compaction built in. Prompt caching is what saves time and money on a system prompt or documents repeated across requests. Claude Managed Agents also runs the agent loop and tools for her.

The alternative is the Messages API, where she writes each request and any agent loop herself. The Claude Academy course on giving Claude the right context teaches with that API.